**I need everything one engineer ran on her own laptop. Can I pass her user ID to Claude's Compliance API and get just those sessions?**

Not as a filter. The Compliance API returns sessions that ran on users' machines through its local session endpoints:

```
/v1/compliance/apps/sessions/local
```

The local session list has no user filter, so you list local sessions organization-wide rather than asking for one person's. Filtering by user exists only on the remote session list, which covers sessions in the cloud. The local endpoints are read-only: they let you list sessions and retrieve transcripts, and nothing more. They are available only to Claude Enterprise organizations, require a Compliance Access Key with the `read:compliance_user_data` scope, and cover some products in beta.